voiceflow-functions is a skill in the Voiceflow plugin for Claude that is for creating or debugging Voiceflow function code, sandbox behavior, fetch parsing, outputs and exit paths. The plugin's listing on claude.com states when it applies: "Use when logic cannot be handled by an existing integration or one API request." The condition names two simpler options, an existing integration and a single API request, and the skill is meant for logic beyond them.